**Q: What's a simple way to keep prompt caching on for every turn of my Python agent loop?**

Pass `cache_control={"type": "ephemeral"}` as a top-level argument to `client.messages.create` on each turn. Prompt caching on the Claude API reuses tokens on subsequent turns instead of reprocessing them. With the Anthropic Python SDK, and your own `MODEL`, `SYSTEM_PROMPT`, `TOOLS` and `messages`:

```python
r = client.messages.create(
    model=MODEL,
    max_tokens=2048,
    system=SYSTEM_PROMPT,
    tools=TOOLS,
    messages=messages,
    cache_control={"type": "ephemeral"},
)
```

You can confirm it through `r.usage.cache_creation_input_tokens` and `r.usage.cache_read_input_tokens`. In the Claude Cookbook's cost optimization notebook (August 9, 2026), turn 1 of such a loop wrote 13,237 tokens to cache and turn 2 read them back. Cached tokens still occupy the context window.